**Q: I listed `api.notion.com` in my vault credential's `allowed_hosts`, but my Claude Managed Agents session still can't reach it. Isn't that the network allowlist?**

It isn't. In Claude Managed Agents (beta), `allowed_hosts` in `networking` on a vault credential decides which requests use the secret. It does not decide which requests are allowed. For an `environment_variable` credential, it names the hosts for which the sandbox's placeholder gets replaced by the real secret.

Reaching a domain also requires permission at the environment level. A secret-substituted request succeeds only when both the credential and the environment include the domain. Each level can include it through `unrestricted` networking or by listing it explicitly in `allowed_hosts`. Check whether your environment's networking covers `api.notion.com` too.